**How to set up a workshop-materials assistant on Claude Opus 5.6**

This assistant edits exercise files and builds slide decks for a trainer over one very long conversation on the Claude API.

**Choose the default posture.** Whether Claude Opus 5.6 acts or advises when a request is vague can be steered by prompt. The trainer wants things done, so the system prompt includes:

```text
<default_to_action>
By default, implement changes rather than only suggesting them. If the user's intent is
unclear, infer the most useful likely action and proceed, using tools to discover any
missing details instead of guessing. Try to infer the user's intent about whether a tool
call (e.g., file edit or read) is intended or not, and act accordingly.
</default_to_action>
```

A trainer who prefers to approve everything would use a `<do_not_act_before_instructions>` block, which holds Claude to information, research and recommendations until edits are explicitly requested.

**Ask for decks with design in the brief.** Claude's latest models, Claude Opus 5.6 included, usually produce a usable presentation, animation or visual document on the first try. Name the qualities you want:

```text
Create a professional presentation on spreadsheet basics. Include thoughtful design elements,
visual hierarchy, and engaging animations where appropriate.
```

**Keep standing reminders alive.** After many turns, the assistant needs reminding of the audience level and house style. Older designs wrote such reminders as prefilled assistant text, meaning the start of a reply for Claude to continue. Claude 4.6 and later models don't support that on the last assistant turn, so insert the reminder into the user turn. If the assistant becomes a more complex agentic system, supply the context during context compaction, or offer a tool holding the style guide once a turn count is reached.